Rule R2, "Three-dimensional scope preservation", in the `k12-lesson-differentiation` science reference (anthropics/k12-teacher-skills) requires every tier to address the original Performance Expectation. Every SEP (science and engineering practice), CCC (crosscutting concept) and DCI (disciplinary core idea) element must appear in all tiers, including the hard cases. For states other than Texas, the three dimensions of the Next Generation Science Standards (NGSS) are non-negotiable: each tier has the same foregrounded practice(s), the same crosscutting concept lens and the same disciplinary core idea.